Claude Sonnet 5.6's system prompt for claude.ai and the Claude apps is public. A system prompt is the set of instructions given to a model ahead of the conversation, and Anthropic posts this one among the system prompts release notes of the Claude Platform documentation. The address is https://platform.claude.com/docs/en/release-notes/system-prompts/claude-sonnet-5-6. What appears there is the prompt that the model with ID `claude-sonnet-5-6` uses on claude.ai and in the Claude apps.